**First time using a hosted browser provider with Claude's browser toolset. Which secrets or data should I watch out for?**

Two values need guarding when you use a hosted browser with the beta browser toolset in the Claude Python or TypeScript SDK. One is the provider's API key. The other is the session's connection URL, which can have a key inside it. Neither should appear in logs, in tool results, or in error text.

Check also whether the provider records sessions. A recording is an additional copy of everything Claude saw and typed in that browser, and the provider's retention terms are the ones that apply to it.